**Q: We already have a search MCP server, and another team is looking at Amazon Bedrock AgentCore. Can Claude Desktop use either one?**

Both work. Claude Desktop on third-party (3P) connects to a search MCP server as a remote entry in `managedMcpServers`. The server can be one that you host, or it can be Amazon Bedrock AgentCore Gateway with the Web Search target enabled. For AgentCore, configure JWT authentication through your identity provider.

Choosing a remote server doesn't by itself keep search inside your organization's boundary, since that depends on where the server is hosted. AgentCore is available in commercial AWS regions.